Scan each invoice parser, retry the ones that fail, then merge the findings: that is the plan an accounting-tool developer wants Claude's helpers to follow. Her attempts to cram "if this, then that" into individual task descriptions are getting unwieldy.

The limit comes from Anthropic's Python orchestration mode example for the Claude API (model `claude-opus-5-6`). Its Workflow tool, which launches parallel subagents, receives only a flat list of subtask strings:

```python
output, is_error = run_workflow(
    self.model, block.input.get("subtasks", [])
)
```

A production harness typically adds sandboxed orchestration scripts. The model emits a short orchestration program containing branching, loops and reduce steps (steps that combine results), and the harness runs that program inside an isolated interpreter. Her retry and merge logic can then be expressed as program structure. This is something she builds into her own harness; the example does not include it.